# Incident review: a quiet stretch in the Activity Feed

**Context.** The team runs a standalone Claude Console organization, meaning one with no parent organization, without Enterprise Frontier Safeguards. A dashboard reads the Activity Feed of the Compliance API, which logs organization activity.

**Observation.** The dashboard showed normal activity, then two nearly blank days, then normal activity again.

**Finding.** An `org_compliance_api_settings_updated` activity sat at each edge of the gap. Claude Console writes this activity to the feed whenever the Compliance API is turned off or back on, and it shows who changed the setting and when. The disable is logged even though other activity stops being recorded while the Compliance API is off. The first entry identified an organization admin who had switched off the **Compliance API** toggle, and the second marked the return to on.

**Was the admin able to do this?** Yes. In an eligible standalone Claude Console organization, an organization admin is the role that enables the Compliance API, and without Enterprise Frontier Safeguards that role can also turn the toggle off. Enablement sits elsewhere in other setups: with the primary owner on Claude Enterprise, for all linked organizations at once, and with a parent organization owner under Centralized Management.

**Impact.** Everything recorded before the change was still present, and recording resumed once the toggle was on. The activity that went unrecorded during those two days can't be retrieved.

**Follow-up.** The dashboard now highlights `org_compliance_api_settings_updated` entries so that a gap has a visible explanation.